Before spending anything, the founder of a used-car marketplace maps out a month of prompt revisions for its Claude-powered listing writer: change, rescore, keep what wins. She has not yet decided how many test cars to include or how often to run each.

Iterating against a score this way is hill-climbing, and the Claude API skill's build-eval workflow (`/claude-api build-eval`) has both numbers budgeted together at the start. The test set must resolve an improvement of the size she would act on. Two routes reach the same resolution: fifty or more inputs with a random held-out slice (cases set aside from the tuning), or fewer inputs with more repetitions, called reps.

For a pass rate, noise is roughly `1/sqrt(n·reps)` with `n` cases. Skipping this step risks the expensive outcome: several paid rounds, then the discovery that the eval could not have seen the win.